With an AWS access key ID, secret access key, session token, region and workspace ID in environment variables, a developer can look up a Claude model by identifier or alias. The key pair is passed to `--user`, joined by a colon:

```bash
curl https://aws-external-anthropic.$AWS_REGION.api.aws/v1/models/$MODEL_ID \
    -H 'anthropic-version: 2026-10-21' \
    --aws-sigv4 "aws:amz:$AWS_REGION:aws-external-anthropic" \
    --user "$AWS_ACCESS_KEY_ID:$AWS_SECRET_ACCESS_KEY" \
    -H "x-amz-security-token: $AWS_SESSION_TOKEN" \
    -H "anthropic-workspace-id: $ANTHROPIC_AWS_WORKSPACE_ID"
```

That command is the Claude Platform on AWS form of the beta Get a Model request.